The label "another organization" covers every Claude organization except the one that runs the Claude Managed Agents (beta) session, and a second organization owned by the same company is included. It is used by the Claude API restrictions on cloud sandboxes with `limited` networking. One group of credentials falls outside the label: access tokens and API keys from your trusted organizations. That exemption has an exception of its own, because it does not hold when a call triggers a Claude Code routine.